Late on a Friday, a developer named Oluwaseun is asked to connect his company's AI agent to a new team workspace before Monday. He expects hours of setup and wants to know which ways in are supported before he commits his weekend.

The Ambiguous listing in the Claude marketplace gives him two routes. Ambiguous, a workspace of 17 productivity apps built for human-AI collaboration, says that agents can get started through CLI or MCP in under a minute. CLI means a command-line interface, used from a terminal. MCP is the Model Context Protocol, a way for AI agents to connect to outside tools. The "under a minute" figure is Ambiguous's own claim in its listing. Oluwaseun can pick whichever of the two fits how his agent already connects to other services.